**Q: We've reorganized teams and I'd like to rename our MCP tunnel in Terraform. Just a cosmetic edit to the name, nothing else changes, right?**

It is not cosmetic. On the Anthropic Terraform provider's `anthropic_beta_tunnel` resource, `display_name` is an optional human-readable name of 1-255 characters, and it cannot be updated in place. Changing it destroys the tunnel and creates a new one. The replacement gets a new `id`, a new `domain` and a new token, and it starts with no certificates. Since a tunnel refuses MCP traffic until it has a certificate, the new one won't carry traffic until you give it one.

By default Terraform blocks this: `deletion_protection` defaults to `true` and refuses the replacement. To rename anyway, set `deletion_protection` to `false` and apply that change first.